**History grew long again after a summary**

An agent on `claude-opus-5-5` already has one summary in its history, followed by eight newer turns. It sends the old summary and the first six of those turns for summarizing and holds back the last two. The Claude API returns one block covering the old summary and those six turns, and the two held-back turns become that block's kept turns. If a retained turn's thinking predates both summaries, both must have come from a preserved-thinking model for it to stay valid. This pattern is compacting again, part of the compaction beta (`compact-2026-09-04`).